Keynotes, demos and conversations with the teams behind Claude can be watched after the fact, because Anthropic recorded them at its developer conference and made them available to replay. The recordings include a summary of what shipped in Claude Code, why Anthropic built it and how to get started, a session named "What's new in Claude Code." The event where all of this was recorded was Code w/ Claude 2026 San Francisco.